A data analyst at a furniture wholesaler has built a reporting dashboard that only employees use, and notices one component is under the GPL. Does that matter if nobody outside the company ever receives the code? The `oss-review` skill in the ip-legal plugin of Anthropic's claude-for-legal repository classes this deployment as internal only: used inside the company and not distributed outside.

According to the skill, most copyleft licenses, the ones that carry source disclosure obligations, do not trigger here because there is no distribution. Two qualifications remain. Attribution for permissively licensed packages is still good hygiene. And AGPL still triggers if users outside the company interact with the software over the network, so opening the dashboard to the wholesaler's suppliers would change the answer for any AGPL component. The skill's review is a first-pass classification, and strong copyleft findings go to an attorney before shipping.